Showing Zoom Video SDK video in a cross-platform Qt6/Qt5 window can be done by converting YUV to RGB (ITU-R BT.601) and drawing with QPainter and QImage. One template divides this among five components: `QtPreviewVideoHandler` previews the user's own video, `QtRemoteVideoHandler` handles remote streams, `QtVideoRenderer` holds the rendering logic, `QtVideoWidget` displays video, and `QtMainWindow` carries the controls. It also plays audio through ALSA, lets users select camera, mic and speaker, and has a session management UI. That template, described in the Zoom plugin's video-sdk/linux skill, is videosdk-linux-qt-quickstart.